To decide whether a Claude app can run at lower effort, a team might be tempted to inspect which eval cases broke after the change. That approach misleads, since the failing cases at reduced effort shift from one run to another. The sound method repeats the eval several times and asks whether quality across the whole set holds up against the existing setting. An effort cut needs this result, called aggregate non-inferiority over multiple runs.